**Q: What is Nimbus Land? I saw the name in the Claude marketplace.**

Nimbus Land is a plugin listed in the Claude marketplace for getting things you build in Claude onto the web and then operating them. Its listing sums it up this way: "Deploy what you build in Claude to the web, then run it: hosting in Canada with logs, errors and builds." That describes two stages. First comes deployment, where your work goes online on Nimbus Land's Canadian hosting. Then comes running the app, where logs, errors and builds are available through the same plugin.